`invoke_agent.py`, a script in Anthropic's archived riv2025-long-horizon-coding-agent-demo repository (built for the AWS re:Invent 2025 demo), has a streaming response parser that throws a warning when `invoke_agent_runtime` is called:

```
Warning: Error processing response stream: a bytes-like object is required, not 'str'
```

The repository's LEARNINGS.md file traces the message to a bug in the boto3 streaming event handler, a mismatch between bytes and str. It labels the problem cosmetic, because the invocation still returns HTTP 200 and the AWS Bedrock AgentCore container runs asynchronously. In the file's words, "The warning is misleading but harmless."